**Checklist please: prerequisites for workload authorization grants on self-hosted Claude Managed Agents.**

Three pieces of server configuration have to be in place:

1. The agent identity settings, the `agent_identity` group that configures agent tokens and their signing key.
2. Entries in `mcp.allowed_hostnames`, the hostnames of the MCP servers that your server can connect to.
3. `agent_identity.wag.authorization_servers`, which lists the OAuth authorization servers to ask for an agent's access token. This one is file-only, with no environment variable.

If the third is missing, the server accepts no new vault credential of type `wag`, and calls made under an already stored `wag` credential fail too.